**How to check tracing support before adding Managed Agents to a Claude app on Google Cloud**

Suppose your application already traces its Messages API requests with OpenTelemetry (OTel), the vendor-neutral standard that records each request as a trace made of steps called spans. You now want to add Managed Agents, where the application sends messages to a session, and you want the session's turns to appear as `anthropic.session.turn` spans. Work through these checks first.

1. **Find the full name of your offering.** Google Cloud has two: Claude Models on Google Cloud (Anthropic managed) and Claude Models on Google Cloud (Google managed). The words in parentheses matter, because the two differ in which APIs have OpenTelemetry support.
2. **If it is Anthropic managed, go ahead.** Claude Models on Google Cloud (Anthropic managed) supports tracing for the Messages API and for Managed Agents, on all models. Your existing traffic and the new sessions are both covered.
3. **If it is Google managed, revise the plan.** Claude Models on Google Cloud (Google managed) supports tracing for the Messages API on all models, and no other API is listed with OpenTelemetry support there. Your current traces remain supported. For traced sessions on Google Cloud, the offering with listed support is the Anthropic managed one.
4. **Leave the model choice alone.** OpenTelemetry is available on every Claude model and is not reserved for particular ones. Switching models does not alter the result of steps 2 and 3.
5. **Choose what to set up.** You can set up SDK tracing, API tracing or both. With both, a request's SDK and API spans appear in one trace.